# Test plan: sparse and unexpected values in Inference hooks frames

Use these fixtures against an AI security server, the service that gives Anthropic allow or deny verdicts for Inference hooks (Claude Enterprise only).

## Tool call frames

Each `tool_use` block carries `tool_info`, which states who runs or provides the tool and not what it can reach.

| Fixture | Expected behavior |
| --- | --- |
| `{"type": "client"}` alone | Parses cleanly. Only `type` is on every tool; other fields are dropped, never `null`, when inapplicable or unknown. |
| `"platform"`, `"application"` | Recognized as run by the Claude API while serving the request, and by Anthropic within the requesting application, respectively. |
| `"third_party"` | Not treated as vetted. It marks a server Anthropic knows of, such as a connector or MCP server. |
| `"client"` | Read as any other tool, usually one the calling application runs. |
| An invented `type` with no other field | Returns a verdict, not an error, since new values might appear. |

## File frames

File checks are in beta, and these frames reach only organizations with **Check files** on.

| Fixture | Expected behavior |
| --- | --- |
| `size_bytes` is `null` | No crash. Anthropic may not know the size when sending, and a number may be caller-reported. |
| `media_type` is `application/octet-stream` | Handled as "neither the bytes nor the caller gave a type." Otherwise the value comes from the bytes where possible, then from the caller's claim. |
| A shortened `file_name` | No rule depends on the characters just before the extension. Long names can be cut, usually keeping the extension, and the upload route may replace the caller's name. |
| `content` is `{"type": "not_sent", "reason": "not_enabled"}` | Accepted as the shape used when **Send file content** is off. |

Every file fixture should include both `content` (the file, or why it isn't sent) and `sensitivity_labels` (what Anthropic's label lookup found), because both are always present.